With matter workspaces enabled, the vendor-agreement-review skill in Anthropic's commercial-legal plugin gives Claude three instructions. It is to load the active matter's `matter.md` for matter-specific context and overrides. It is to write outputs to the matter folder:

```
~/.claude/plugins/config/claude-for-legal/commercial-legal/matters/<matter-slug>/
```

And it must never read another matter's files unless the `Cross-matter context` setting is `on`.